Which of your own buckets does Anthropic check, and when, under the Enterprise Frontier Safeguards beta? A bucket gets one check ahead of its first use by a workspace. Then, once a day, Anthropic checks it if a workspace uses it or if the Claude Console lists it as **Draining** (used earlier, unused now). That recurring test is the daily check. Passing it doesn't confirm that the IAM roles for Transcripts and Safety Cases work, since those roles can fail while the check succeeds.